A backend developer named Tomás is writing a helper function to look up a person's invitation to his company's organization. His first draft puts the person's details into a JSON body, and he is unsure where the identifier should go.

For the Claude API's Get Invite endpoint, part of the beta organization API, the identifier goes in the URL. The endpoint takes one path parameter, `invite_id`, a string holding the ID of the Invite to retrieve. Tomás's helper only needs to place that string at the end of the path:

```bash
INVITE_ID="invite_015gWxCN9Hfg2QhZwTK7Mdeu"
curl https://api.anthropic.com/v1/organizations/invites/$INVITE_ID \
    -H 'anthropic-version: 2026-10-21' \
    -H "Authorization: Bearer $ANTHROPIC_API_KEY"
```

His function signature can therefore accept a single string argument and build `/v1/organizations/invites/{invite_id}` from it.